# Design note: one variable, two Claude Code errors

The environment variable `CLAUDE_CODE_MAX_OUTPUT_TOKENS` configures the maximum length of a response in Claude Code. Two different errors lead to it, and they differ in whether any answer was produced.

The first concerns extended thinking. When the configured thinking budget is larger than the maximum response length, nothing remains for the answer itself, and the API returns a 400:

```text
API Error: 400 ... max_tokens must be greater than thinking.budget_tokens
```

Setting `CLAUDE_CODE_MAX_OUTPUT_TOKENS` to a number above the thinking budget resolves it.

The second concerns a reply that ran until it used every output token the request allowed:

```text
API Error: Claude's response exceeded the ... output token maximum. To configure this behavior, set the CLAUDE_CODE_MAX_OUTPUT_TOKENS environment variable.
```

Here the message itself names the variable as the control. Its value is capped, so it can't be raised without bound, and the size of the request matters too. A prompt such as "write all five modules" can be recast as "write one module per reply", or a long document can be requested section by section, so that each reply fits.

A cut-off reply isn't wasted. The text that Claude produced up to the limit remains in the conversation, and answering `continue` in an interactive session asks Claude to supply what is missing.